Responsibility for a final prior authorization decision stays entirely with the payer organization, even when an AI has drafted the recommendation. Appropriate professionals must review and confirm each AI-generated recommendation before it is final, and they can accept it, reject it, or override it with documented justification. These terms appear under the headings "DRAFT RECOMMENDATIONS ONLY" and "HUMAN REVIEW REQUIRED" in the README of the Prior Authorization Review Skill in Anthropic's Claude for Healthcare plugin.